**Session patterns and hosting tiers in the Claude Agent SDK**

A session in the Claude Agent SDK is one conversation: the prompt history, tool calls and results that the SDK writes to disk so the conversation can be continued later with `resume=`. The hosting guide numbers four deployment patterns, and the Claude Cookbook's hosting notebook maps them onto its tiers: Docker (1a and 1b), Modal (2) and Kubernetes (3).

*Pattern 1, ephemeral sessions.* One prompt arrives, one process handles it, and the process exits. This is tier 1a. No server is involved; cron or a queue worker runs the container on any host.

*Patterns 2 and 3, long-running and hybrid sessions.* Here a process either holds conversation state across turns or rehydrates it. The notebook's Python HTTP server, `server.py`, implements this shape by combining `resume=` with a volume mounted at `/data`. Tier 1b on Docker, tier 2 on Modal and tier 3 on Kubernetes all serve it. They differ on two points only: who keeps the process alive, and how callers reach it.

*Pattern 4, single containers.* Many sessions are multiplexed into one container. Tiers 1b and 2 work exactly this way. A container is the unit of isolation, often called the blast radius, so sessions that share a container share that radius. Tier 3 exists for the point at which sharing stops being acceptable and each session needs its own.

The patterns overlap: a Modal deployment serves long-running or hybrid sessions and is a single container at the same time.